**What to copy when a plugin hook moves to a remote machine**

Users must be able to read and run a hook's scripts without being able to change them. That is the permission rule when an administrator sets up a plugin's hook in Claude Code managed settings for Claude Desktop SSH sessions: only an administrator writes to the script folder, anything inside it, or the folders above it. Fill that folder on the remote machine with the hook's scripts and the files they read, and take the hook definition itself from the plugin's `hooks/hooks.json`.